# Troubleshooting context trimming in Claude API agent loops

## The request is rejected right after my code shortened old tool results

**Typical setup.** A Python helper deep-copies `messages`, walks the user messages that have list content, and rewrites each tool result with a function supplied by the caller:

```python
if block.get("type") == "tool_result":
    block["content"] = summarize(block["content"])
```

**Likely cause.** Some Claude models run a preserved thinking check. For them, the rewrite above is a change to conversation history, and every thinking block that comes after the changed result is no longer valid. A rejection of the next request is a possible consequence.

**Fix.** Remove the thinking blocks that follow the edited result in the same pass, or move the trimming to the server. The server-side options are context editing, which drops stale content, and compaction, which summarizes older turns. Both are set in `context_management.edits` on `client.beta.messages.create`.

## The compaction summary changed more than expected after I added `instructions`

**Likely cause.** The `instructions` string on the `compact_20260112` edit steers what the summary keeps, but it substitutes for the default summarization prompt. A short note written as an addition, such as "also keep claim IDs," becomes the whole prompt.

**Fix.** State everything the summary should preserve in the string, or omit `instructions` to use the default prompt.

## Compaction has not happened yet and I want a summary now

**Likely cause.** Triggered compaction waits until the conversation crosses its token threshold, which is 150K input tokens by default.

**Fix.** Use on-demand compaction, a beta form of the feature in which your application requests the summary itself.